The doc-extract skill in the Claude for Healthcare plugin is built as one script with no state. It reads an input file, prints JSON to stdout, and writes nothing to disk. The skill itself calls this design "PHI-safe", PHI meaning protected health information, on the grounds that it keeps no caches and creates no temp files. If extracted text needs to be cached, that responsibility belongs to whichever caller invoked the script.